**Keeping all of an agent's model requests in one geography**

If every model request of a Claude Managed Agents agent should be served from one geography, replace the bare model ID with an object and add the pin:

```json
{"id": "claude-opus-5-6", "inference_geo": "us"}
```

Writing the pin is only half of the job, because the workspace must allow that geography. The check happens at three moments: saving the agent, creating a session, and serving each turn. The workspace allowlist consulted at all three is `allowed_inference_geos`, and the pin itself is the `inference_geo` key.